# Review: an MCP SDK's everything server checked against SEP-1730

A maintainer of a Model Context Protocol (MCP) SDK submits an "everything server", the Example Server that the tiering proposal SEP-1730 (created 2025-10-29) asked each SDK to implement from a spec. The submission is summarized like this:

```text
Location: separate repository, outside the SDK
say_hello                returns simple text
show_image               returns an image
tool_with_logging        structured output; logs start, end
tool_with_notifications  structured output; one notification
```

**Matches the sketch.** `say_hello` should return simple text and `show_image` should return an image, as they do here.

**Missing log event.** The sketched spec has `tool_with_logging` return structured output and log three events: start, process, end. The process event is absent.

**Missing notification.** `tool_with_notifications` should return structured output and have two notifications, not one.

**Wrong location.** SEP-1730 intended the server to be checked into the SDK's own repository, where it doubles as an example for server implementers.

**Coverage beyond tools.** In the simplified conformance testing, each SDK's server resembles the Everything Server, and a Conformance Test Client runs against it. Executing a "hello world" tool is only one of the example test cases. The others are getting a prompt, getting a completion, getting a resource template and receiving notifications, and the summary does not show prompts, completions or resource templates.

These comments follow a sketch: the proposal left the structured output format as a placeholder. SEP-1730 is Final and preserved as a historical record, so the current MCP specification and its changelog hold the authoritative requirements.